**Our finance job matches Claude spend to employees by email, and the join suddenly finds no matches. We recently updated the API version header. Related?**

Very likely, if the header is now `anthropic-version: 2026-10-21` and the job reads `actor.email`. In that Claude API version, the Claude Enterprise Analytics API dropped `actor.email` from the per-user cost report. The field to use instead is `actor.email_address`.

The per-user usage report received the same change, so any sibling job that reads usage by person needs the same edit:

- Per-user cost report: replace `actor.email` with `actor.email_address`.
- Per-user usage report: replace `actor.email` with `actor.email_address`.

Point the join key at `actor.email_address` and rerun the job.